**A user's long chat just died with "The block is bound to a different conversation." Can my server recover it automatically?**

Yes. The Claude API returns that 400 when content before a thinking block has changed, and resending unchanged won't help. With the `thinking-binding-controls-2026-08-01` beta header and `"error"` on your normal requests, have the handler log the failure and move that one conversation to this setting:

```json
{"thinking": {"type": "adaptive", "block_binding": {"prefix_mismatch_behavior": "drop_block"}}}
```

Save the choice alongside the conversation and send it on all its later requests, since the API doesn't remember it. Resend exactly once. If the identical error returns, the setting never reached the API, so look for a proxy or library removing the header. Dropping thinking can cost more and affect quality and latency.